**Handover notes: the refusal-handling code in our Claude Platform services**

You are inheriting the code that reacts when Claude refuses a request. These notes cover the model behind it and three places that need care.

**How the parts relate.** A refused request produces a refusal as its response. Fallback hands the request to another model. Fallback credit is redeemed by a retry that uses the credit token of a refusal.

**The middleware.** Our services use client-side fallback, which is middleware in the Claude SDKs, and they are written in more than one language. Expect the configuration to look different between repositories, because the middleware differs by language. Look up its names and options for the SDK in front of you, and read its retry rules before you change any retry logic near it.

**The credit token.** Code that redeems fallback credit should not assume that every refusal carries a token, since there are conditions for when one does. A retry also has to match certain things for redemption, so check those requirements before editing a request between the refusal and the retry. Handling is specified for each mode and each platform. Revisit it if a service moves to another platform or another mode.

**Other entry points.** A refusal can reach our code through batches, threads, compaction and Managed Agents. How it shows is specified for each of those four features. When a team adopts one of them, read that feature's description and extend the handler as part of the same change.